The done-gate for Step 6 (Match behavior) of the Claude Code Migration Kit has two requirements. Every test in the parity referee, the check that compares the port with the old code, must pass, and the original suite must have been re-run on the original code with zero inherited failures. Both counts are documented in the report. For redesign migrations with no inherited suite, the gate is the built parity referee's scenario list, signed off by the human.